**File size limits when adding Claude Science app work**

The size limit for files moving from the standalone Claude Science app to Claude is 250 MB, and larger files stay where they are. A lower limit of 30 MB applies to most images, to some other files, and on the Free plan. Some skipped files can be attached to a chat separately. If a file within these limits was skipped because of its size, add your work again.